**A clean plan that hides extra access**

An infrastructure lead at a food-delivery company relies on `terraform plan` reporting no changes as proof that nobody has touched access settings. Then she learns a teammate enabled a federation rule in the analytics workspace by hand.

The Anthropic Terraform provider doesn't undo this. When a rule is enabled in another workspace outside Terraform, it stays enabled, and an ordinary plan reports no changes. The addition does appear in the rule's `workspace_ids` attribute with a refresh-only plan:

```sh
terraform plan -refresh-only
```

Timing matters. The next `terraform apply` writes the updated list to state, and no plan after that shows the difference, so the check has to run before applying. To find out afterwards what happened, use the Compliance API, which records such federation rule changes along with who made them.